# Trimming a latency log line

To track response times, a bike-share operator's developer writes one line per screened Claude upload into the application log that the whole engineering group searches. The line includes who uploaded the file and what it was called.

Those fields don't belong there. In a file frame from Inference hooks (Claude Enterprise only, file checks in beta), `actor`, `file_name` and `content` can hold personal data: `actor` can include an `email_address`, and `content` can carry the entire file. An AI security server should keep all three out of general-purpose logs.

Timing needs none of them, as this Python line shows:

```python
log.info("type=%s request_id=%s action=%s ms=%d",
         frame["type"], frame["request_id"], verdict["action"], elapsed_ms)
```

The verdict's optional `reference_id`, the server's own identifier for an evaluation, should likewise stay opaque, with no request content or personal data.